Even when connecting to the server or chatting fails, the Rust chatbot from the Model Context Protocol (MCP) client tutorial still runs the method that stops its MCP session and server child process. Error propagation is postponed: `result?;` and `cleanup_result?;` come after `client.cleanup().await`. What makes the delay possible is that `main` captures the outcome of connect and chat from an awaited `async` block into a variable named `result`.

```rust
let result = async {
    // connect_to_server, then chat_loop
}
.await;

let cleanup_result = client.cleanup().await;

result?;
cleanup_result?;
```